# Questions and answers: moving from a browser driver to a desktop driver in TypeScript

A developer who already uses the browser toolset in the Claude TypeScript SDK may next need Claude's computer use tool, which works on a desktop through screenshots, mouse, and keyboard. Both toolset classes are in beta.

**What do I extend?** Extend `BetaAbstractComputerToolset20260801`, exported from `@anthropic-ai/sdk/helpers/beta/toolsets`, and write one method per tool. That subclass is the driver.

**Can I reuse my constructor options?** `configs`, `confirm`, and `toolConfigs` (`tool_configs` in Python) are passed as they are for the browser class. Drop the URL policy and the file policy, and expect no state report. Those three belong to the browser class only.

**Must I write all the tools?** No. The toolset has 17, and those you leave unimplemented are sent to the API as disabled.

**Do I enable tools one by one?** No. Implementing a tool is enough, because each implemented tool is on by default. This differs from the browser class, where `javascript_exec` and `file_upload` start off.

**What types does an `execute` override use?** Its `name` parameter is a `BetaComputerMemberName` and its `input` parameter is a `BetaComputerMemberInput`. Import both from `@anthropic-ai/sdk/resources/beta`.

**Does overriding `execute` change anything else?** Yes. The class then counts as implementing `type`, `key`, and `hold_key`. The constructor raises a configuration error unless you supply a `confirm` callable, which approves or refuses each call, or turn those tools off through `configs`. Implementing any one of the three directly triggers the same requirement. In TypeScript, the method for the `type` tool is spelled `type_`.